**Sketching a system for a planning meeting**

Bilal has to explain the checkout architecture tomorrow and usually photographs boxes drawn on paper. From Claude Code, the `/whiteboard [brief]` skill makes a new whiteboard from a short description, as a Claude Whiteboards artifact:

```
/whiteboard a service map of the checkout flow
```

Three requirements apply: Claude Code v2.1.323 or later, a session where artifacts are available, and an account where the Whiteboards template is available.

When Bilal first typed `/white`, the command wasn't listed. His organization had the Whiteboards template turned off, and in that state the command doesn't appear. The fix was to ask an Owner of the organization to turn the template on.